Gareth left his job at an architecture firm, and the firm closed his work mailbox. His Claude Pro subscription was registered to that address, so he can no longer log in, and he can't reach Settings > Billing to stop the subscription himself.

Claude's Support team can assist in this situation, for Pro and Max subscriptions alike. Gareth contacts Support from an email address he can still access, such as his personal one, and puts the old work address in the 'cc' field of his message. In that message he confirms that he wants to cancel the subscription associated with the copied email address. If he also intends to verify a new Claude account with the same phone number, he should ask in the same message for that number to be unlinked from the old account.